**I work in corporate development, not at a bank. My understanding is that the Datasite plugin for Claude is aimed at teams like mine too. Is that correct, and what does it promise about security?**

That's correct. The Datasite listing in the Claude marketplace says the plugin, which connects Claude to a Datasite virtual data room for M&A deals, is built for three groups: advisors, bankers and corporate development teams. On security, the listing describes the plugin as "backed by the enterprise security and permissioning every transaction demands." It also makes two short promises: "No workflow interruptions. No security trade-offs." Those statements are claims that the listing makes about the plugin.